When a new Claude Managed Agents agent should run in a sandbox configuration that already exists, describing that sandbox again in a YAML file backfires. `ant apply` would build a second environment from the file. The setup therefore skips the environment file and omits it from the `ant apply` arguments. Each place that needs an environment, whether the session-creating runtime code or a deployment file's `environment_id` field, refers to the existing one by its `env_...` ID.